**Do I need a sidecar or cron job to keep a fresh JWT on disk for a pod that calls the Claude API through federation?**

No. Kubernetes handles it with a `projected` volume that has a `serviceAccountToken` source. The projection writes a fresh JWT to the mount path and rotates it before `expirationSeconds` elapses. For Claude API Workload Identity Federation, set the audience and lifetime to what your federation rule expects, and mount the volume read-only:

```yaml
spec:
  serviceAccountName: inference-worker
  volumes:
    - name: anthropic-token
      projected:
        sources:
          - serviceAccountToken:
              audience: https://api.anthropic.com
              expirationSeconds: 600
              path: token
  containers:
    - name: app
      image: your-registry/inference-worker:latest
      volumeMounts:
        - name: anthropic-token
          mountPath: /var/run/secrets/anthropic.com
          readOnly: true
```

With this spec, the token file is at `/var/run/secrets/anthropic.com/token`.